**Q: People keep saying "config-surface lever" about hill-climbing changes. How is that different from a prompt edit, practically?**

A config-surface lever is anything validated server-side at create or call time: a model parameter, a tool config or `effort`. Prompt content is outside that category. The distinction matters in eval hill-climbing, where each round changes a Claude-powered app and reruns a fixed eval, because a config value can be rejected outright. A round that changes such a lever therefore gets a premise probe before the full pass. Run one case and confirm that the setting is accepted. Where the response exposes the setting, also confirm that it is echoed back. Only then run the entire set.